**A project for questions about the organization**

An administrator who wants users to ask Claude about their own organization has a project on offer for that purpose. In Claude Desktop on third-party platforms (3P), version 20.10192.0 or later, open the in-app configuration window, go to **Managed projects** (the projects added for every user), and open the **Add** menu. One option there has Claude answer such questions from whichever connectors the user has turned on. It is named **Ask your org**.